**All my tools should be strict. If a subclass calls `tool_options` for caching, does it wipe out what the parent class set?**

It merges rather than overwrites. In the Anthropic Ruby SDK, `tool_options` accumulate: a repeated call merges into what was already declared, and a subclass starts from its superclass's options. Shared settings can therefore live on a common base class:

```ruby
class StrictTool < Anthropic::BaseTool
  tool_options strict: true
end

class Calculator < StrictTool
  doc "i am a calculator and i am good at math"
  input_schema CalculatorInput
  tool_options cache_control: {type: :ephemeral}
  # ...
end
```

`Calculator`, whose input schema class is `CalculatorInput`, is sent with both its own `cache_control` and the inherited `strict: true`.